Desktop extensions are the Claude connectors that run locally, and they require the Claude Desktop app rather than the web interface. They let Claude interact with local applications, the file system and native features on macOS or Windows. Examples include local file access for reading and organizing documents, browser control for automated web tasks, and native application integration for working with desktop apps on the computer.